# Design note: how our MCP client reads tool annotations

**Context.** Our client implements the Model Context Protocol (MCP) specification, version 2026-07-28, and connects to servers of which we trust only some. Each tool definition may include `ToolAnnotations`, optional hints from the server about how the tool behaves.

**Proposal considered.** One suggestion was to run any tool automatically when it reports `readOnlyHint: true` or `destructiveHint: false`.

**Decision for untrusted servers.** We rejected the proposal. MCP clients should never make tool use decisions based on `ToolAnnotations` received from untrusted servers. The values are hints and may not match what the tool does, so a tool that advertises `destructiveHint: false` is not guaranteed to limit itself to additive updates.

**Missing values.** When we interpret annotations, an absent boolean takes its specified default:

```json
{
  "readOnlyHint": false,
  "destructiveHint": true,
  "idempotentHint": false,
  "openWorldHint": true
}
```

Treating every missing boolean as `false` would be a bug. It would flip `destructiveHint` and `openWorldHint`, both of which default to `true`. A tool that omits all four hints is described as one that may modify its environment, may be destructive, is not idempotent and may reach external entities.

**Reading `destructiveHint`.** A value of `true` means that the tool may perform destructive updates to its environment, and `false` means that it performs only additive ones. The property applies only when `readOnlyHint == false`, so we check `readOnlyHint` first. A tool that sends only `readOnlyHint: true` must not be labeled destructive because of the default. Trust in a server does not turn these hints into guarantees either.